**Reviewing our prompt library: one file uses `<ctx>`, another `<stuff>`, another `<context>`. Worth cleaning up?**

Yes. Two best practices apply when you structure prompts with XML tags for current Claude models (Claude 4.6 and later models, and Claude Haiku 4.5). First, use consistent, descriptive tag names across your prompts, so settle on something like `<context>` everywhere and drop vague names such as `<stuff>`. Second, nest tags when the content has a natural hierarchy. Documents are the typical case: the whole collection goes inside `<documents>`, and each item goes inside `<document index="n">`.

```xml
<documents>
  <document index="1">...</document>
  <document index="2">...</document>
</documents>
```

Check for both during the cleanup, since related items sitting side by side may belong under a parent tag.